**What goes in the `NODE_EXTRA_CA_CERTS` file (Claude Desktop on macOS)**

The file named by `NODE_EXTRA_CA_CERTS` gives private CA certificates to the agent, the Claude Code engine in Claude Desktop on 3P (third-party inference), on macOS with version 4.16336.0 or later. It is one PEM file holding the root certificate of every private CA that sessions need; intermediate certificates can be included with their roots. Store it where every user of the device can read it and only administrators can change it. In Claude tab sessions it replaces the CA list that the app gives the agent, so an omitted private CA can stop working there.